At the heart of a language-school app's lesson builder sits a long `while` loop. It sends a request to Claude, runs whichever tool was asked for, passes the result back and repeats. The developer also maintains the server that keeps this loop alive, and she would rather spend her time on lesson quality.

With Claude Managed Agents she does not run that loop. The product is hosted, and Anthropic runs the agent loop. By default Anthropic runs the sandbox and the infrastructure too, provisioning a sandboxed container for each session, which is one run of the agent. Her part is to define the agent in an agent config (tools, skills, model, system prompt) and the sandbox in an environment config.

If the school later wants tools to execute on its own machine, a `self_hosted` environment moves tool execution to the developer's own worker.